# How to report a file download from Claude's browser use tool

With the browser use tool (`browser_toolset_20260801`, Messages API), your application operates the browser, so it has to tell Claude about downloads. It does so through `state_changes`, the side-effect list in a result's `browser_state` block. A download is asynchronous and may outlast the call that triggered it, so it is described by up to three event types linked by an identifier.

1. **Assign a `download_id`**, such as `"dl-1"`, and use it on every entry about that file.
2. **Send `download_started`** on the result of the click or navigation during which the transfer began. It carries `download_id` and `url`, where `url` is the final address that serves the file once redirects are done.
3. **Send `download_completed`** on the result of whatever call is running at the moment the file finishes, even an unrelated `screenshot`. `path` and `size_bytes` are optional. Supply `path` only if another tool in that environment, like the bash tool or `file_upload`, can read the file at that location. Otherwise the download is identified by `download_id` alone.
4. **Send `download_failed`** if the transfer fails or is canceled, with `download_id`, `url` and, when the browser gives a reason, `error`.

A completion entry looks like this:

```json
{
  "type": "download_completed",
  "download_id": "dl-1",
  "url": "https://example.com/pricing/price-list.csv",
  "path": "/home/user/downloads/price-list.csv",
  "size_bytes": 48213
}
```

Report each event a single time; don't relist unfinished downloads on every result. One block holds at most one entry per `download_id`, so a small file that begins and ends within one call gets only `download_completed`. If the event happens during a call that returns `is_error: true`, hold it for the next successful result.